Round-3 transcript-driven cleanup is the prompt work behind one measured rescue of a cheap cell during a Claude app migration. With the model frozen, the cleanup raised the mid tier's low-effort cell from 0.64 under the dated prompt to 0.98. The finding has a limit. It says nothing measured about the Step 1 audit, the lighter mechanical prompt review done before the model × effort grid is explored. Whether that audit alone recovers such a cell is untested.